Bringing portfolio intelligence and asset allocation expertise to more advisors is a broader effort in which working with Anthropic is "an important step", in the words of BlackRock. A separate view, that judgment and accountability stay with the advisor while Claude helps teams work seamlessly across clients' financial lives, came from Mercer Advisors. Both comments appeared when Anthropic announced Claude for Financial Advisors.